Is it time to upgrade? A podcast editing company's developer notices that the IAM roles on his working Amazon S3 setup have plain names like `anthropic-efs-ingest`, while a freshly downloaded file creates seven roles with longer names. He considers copying the new file into the existing Terraform folder to bring things up to date.

He should not. His bucket serves customer-owned storage in Enterprise Frontier Safeguards (EFS, in beta), holding a Claude workspace's Sealed Safety Data, and Anthropic reaches it by assuming those IAM roles. Applying a seven-role file in that folder deletes the fixed-name roles and cuts off Anthropic's access.

When a setup has already passed **Test setup** in the Claude Console and its roles have fixed names, both the setup and its storage destination stay exactly as they are.